**Estimation memo: the work behind each kind of fallback on Claude Platform**

To: engineering lead. Subject: sizing the fallback project.

Fallback means that another model takes over a request that Claude refused. Claude Platform offers it in two forms, and the tasks differ enough to be estimated separately.

**Option A: server-side fallback.** The `fallbacks` field of the Claude API request governs this form. The work divides into a request part and a response part.

1. *Requests.* A server-side fallback request consists of attempts. Someone has to study the rules for `fallbacks`, which determine how each attempt's settings resolve and how the field works with other features, and compare them with the settings and features that we send today.
2. *Responses.* What a response holds after a fallback is documented both with streaming and without it. We use both, so this counts as two items.
3. *Next turn.* Our conversations have several turns, so we also need to implement what to send back on the turn after a fallback.

**Option B: client-side fallback.** Middleware in the Claude SDKs carries out this form. The middleware differs by language, and its names and options are given per SDK along with its retry rules. The estimate needs one line for each SDK language in our codebase, since a configuration written for one language cannot be assumed to carry over to another. It also needs one line for reviewing the retry rules.

**Sizing drivers.** The cost of option A grows with the features that we combine with `fallbacks` and with our response paths. The cost of option B grows with the number of languages.